Ravi reviews pull requests for a team that generates much of its code and interface work with AI. His only check has become whether the thing runs. When a screen feels wrong, his comments amount to "make it better," and the next version is no closer.

The Discernment for builders module of AI Fluency for Builders, a Claude Academy course, spends 2 lessons on this. Discernment is one of the four competencies of the 4D Framework, and here it is applied to everything AI produces. Ravi would learn to evaluate AI-generated work, including code, across five lenses: correctness, quality, fit, experience and responsibility. He would also learn to critique AI-generated designs and AI-built user experiences with feedback specific enough to act on. The intent is that "it works" stops being the bar and the builder's taste becomes the differentiator.